One click runs an entire set of test cases against a prompt, after the user has edited the cases as needed. Those cases can come from a CSV import, from manual entry, or from Claude, which creates them automatically through "Generate Test Case." This workflow for building and running a test suite belongs to Evaluate, the Anthropic Console feature that Anthropic announced on July 9, 2024.